`x-zm-signature` and `x-zm-request-timestamp` are used in the current sample pattern for verifying Zoom Scribe webhooks, together with HMAC-SHA256 and a `sha256=` prefix, according to the Scribe troubleshooting guide in the partner-built Zoom plugin (anthropics/knowledge-work-plugins). When verification fails, the guide says to confirm three things: that the raw body is captured before JSON parsing, that the timestamp header was included in the signed string, and that the shared secret matches the job notification config.